Parallel tool use refers to Claude making tool calls in parallel, where a tool call is Claude's request to run one of the developer's tools. On Claude Platform this behavior is adjustable in both directions: a developer can enable parallel tool calls or disable them. Working with the feature also involves formatting the parallel calls and paying attention to the message history of the conversation.